A developer who wants to give Claude domain-specific knowledge can learn one technique for it, Retrieval Augmented Generation (RAG), from a tutorial in an Anthropic GitHub repository. The lesson itself is a notebook named `guide.ipynb`. Example and test data sit in `data/`, and the Promptfoo scripts for evaluation sit in `evaluation/`. All three belong to the RAG cookbook, found under `capabilities/retrieval_augmented_generation` in the claude-cookbooks repository.